Activated and waiting for a workspace is the state that the Claude Console calls Ready in its **Storage destinations** list for the Enterprise Frontier Safeguards (EFS) beta. One stage earlier, with registration done but activation outstanding, the same list says Needs setup. On the bucket's External Storage, the record of it in the Admin API, these two states appear in `status.type` as `available` and `pending_configuration` respectively.